To let a partner, a friend or a couple of other people text a Claude Code assistant over iMessage, the user needs each person's handle. A handle is either a phone number shaped like `+15551234567` or an email address shaped like `someone@icloud.com` (these two are only samples). Each handle is then added in the iMessage channel plugin with `/imessage:access allow <handle>`, for example:

```
/imessage:access allow someone@icloud.com
```